# Code review: porting an environment-creation script to Claude Platform on AWS

A teammate moved a curl script for the beta Create Environment endpoint (`POST /v1/environments`, which creates a cloud or self-hosted environment) from the Claude API to Claude Platform on AWS. The submitted version:

```bash
curl https://aws-external-anthropic.$AWS_REGION.api.aws/v1/environments \
    -H 'Content-Type: application/json' \
    -H 'anthropic-version: 2026-10-21' \
    -H 'anthropic-beta: managed-agents-2026-04-01' \
    -H "Authorization: Bearer $ANTHROPIC_API_KEY" \
    -d '{"name": "python-data-analysis", "config": {"type": "cloud", "networking": {"type": "limited", "allowed_hosts": ["api.example.com"]}, "packages": {"pip": ["pandas", "numpy"]}}}'
```

**Comment 1, URL.** This part is right. The regional host and the first three headers can stay.

**Comment 2, authentication.** The bearer API key was carried over from the Claude API version. Claude Platform on AWS signs the request with AWS SigV4 instead, which curl does through `--aws-sigv4` and `--user`.

**Comment 3, headers.** The AWS form of the call adds two more: `x-amz-security-token` with the AWS session token and `anthropic-workspace-id` with the workspace ID.

**Comment 4, body.** `allow_package_managers` was dropped during the port. It defaults to `false` on creation, and it must be `true` when `packages` are specified under `limited` networking. The body needed no edits at all, since the same JSON is used on the Claude API, Claude Platform on AWS and Google Cloud (Anthropic managed). Only the URL, the authentication method and the way of specifying the workspace change.

The revised script:

```bash
curl https://aws-external-anthropic.$AWS_REGION.api.aws/v1/environments \
    -H 'Content-Type: application/json' \
    -H 'anthropic-version: 2026-10-21' \
    -H 'anthropic-beta: managed-agents-2026-04-01' \
    --aws-sigv4 "aws:amz:$AWS_REGION:aws-external-anthropic" \
    --user "$AWS_ACCESS_KEY_ID:$AWS_SECRET_ACCESS_KEY" \
    -H "x-amz-security-token: $AWS_SESSION_TOKEN" \
    -H "anthropic-workspace-id: $ANTHROPIC_AWS_WORKSPACE_ID" \
    -d '{"name": "python-data-analysis", "config": {"type": "cloud", "networking": {"type": "limited", "allow_package_managers": true, "allowed_hosts": ["api.example.com"]}, "packages": {"pip": ["pandas", "numpy"]}}, "description": "Python environment with data-analysis packages."}'
```